Default effort on Claude Platform is the effort level a model runs at when a request doesn't choose one, and it is not the same for every model. Claude Opus 5.5 has `medium` as its default. Claude Sonnet 5.5 has `high`. Claude Fable 5.2 also has `high` as its default on the Messages API. Effort is one of the levers that exchange cost for intelligence, along with model choice.